Connecting Claude to live finance data is the stated job of a plugin in the Claude Marketplace on claude.com. Its tagline names three activities, asking, analyzing and acting, all applied to financial planning and analysis (FP&A) data. The plugin is called Aleph, and the exact wording on its marketplace page is "Ask, analyze, act on FP&A data."